Before a verifier accepts a checkpoint signing key for the beta Access Transparency log, the key needs confirmation from somewhere the log's serving path has no power to change. Appearing in a response from `GET /v1/compliance/transparency_log/keys` is not that confirmation. For keys pinned by tooling and keys kept from a previous call alike, compare the fingerprint with the list Anthropic publishes outside the API and treat an unlisted key as illegitimate. That list is the published key fingerprints table.